The usage limit in Claude for Education is not a single fixed message count. It varies based on three things: the length of messages, the files attached to them and the length of the conversation. Users on a university-sponsored account receive warning messages about their remaining messages before they reach the limit, so the limit is signaled in advance.